Before adding anything to Claude, Devin, who handles the photos for a small community theater, likes to know what he is installing and which outside service it talks to. He has found a marketplace listing that promises to clean up grainy photos, and he wants a list of its parts.

The plugin is Image Enhancer, and its Claude marketplace page names two included components. The first is a connector called Megascenes Image Enhancer, which connects to megascenes.com. The second is a skill named `image-enhancer`, meant for requests to enhance, unblur, restore or sharpen a blurry, noisy or old photo. Devin's question about outside services is therefore answered by the connector: the site it reaches is megascenes.com, and the photos the plugin works on come from the user's MegaScenes library.